**Q: My understanding is that the lightweight CRM from crm-autopilot only works in Google Sheets, so I need Sheets connected first. Correct?**

No. In the crm-autopilot skill of Anthropic's Small Business plugin, the lightweight CRM is the customer and deal tracker Claude builds for owners without a CRM. Its default home is Google Sheets or Excel, because every owner can open it, share it and take it with them. Other homes are allowed, though. Notion is used when the owner already works in it; the skill considers Notion better for notes and worse for anything numeric. When nothing is connected, a local file still works. The skill tells Claude to ask where the CRM should live once and then stop asking.